`period_end_utc` is a column in the CSV files downloaded from the **Analytics** page (in beta) of the Claude for Government tenant admin portal. Its value is midnight after the last day that the line covers, or the hour that the figures run up to if that hour is earlier. The **This table** file, which exports the loaded table, is the exception: there `period_end_utc` is always midnight.